**`workflow_run.error` on a Claude Managed Agents stream**

`workflow_run.error` is an event that a dynamic workflow run can produce in a Claude Managed Agents (beta) session. Despite its name, it does not close the run. A run counts as open from its `workflow_run.created` event until its `workflow_run.status_ended` event, and an error event in between changes nothing about that. A client that tracks open runs by ID leaves the ID in its set when `workflow_run.error` arrives and removes it only at `workflow_run.status_ended`.